**A silent audio recording from a Zoom Meeting SDK app on Windows**

When an audio file captured with the Zoom Meeting SDK on Windows plays back with no sound, the likely culprit is a set of wrong audio format parameters. That diagnosis comes from the Meeting SDK Windows reference of the partner-built Zoom plugin in anthropics/knowledge-work-plugins. Its fix has three steps: check the sample rate, verify the channel count, and give the player the correct values, as in this command:

```cmd
ffplay -f s16le -ar 32000 -ac 1 audio.pcm
```

The two values to check come from the raw audio object, through `data->GetSampleRate()` for the rate and `data->GetChannelNum()` for the channels.